# Reading the outcome of an Anthropic TypeScript SDK ecosystem test run

The ecosystem tests of the Anthropic SDK for TypeScript run with `pnpm test:ecosystem`, which builds and packs the SDK and runs every project against a local mock server. Each project is described by a `project.json`. This guide covers what the outcomes mean.

**The project was skipped.** Check two fields. `requires` lists binaries that must be on `PATH`, for example `["deno"]`, and a missing binary causes a skip unless the project was named on the command line. The optional `minNodeVersion` causes a skip on older Node versions.

**An error message starts with `mock:`.** The mock server received a request that the SDK built incorrectly and answered with a 4xx. The failure appears at the call that sent it.

**The project reports `XFAIL`.** Its `knownFailure` field records why it currently fails because of an SDK bug, so the failing step does not fail the run. The field does not cover installation: a failing install still fails the run.

**The project reports `XPASS`.** The step covered by `knownFailure` now passes. This fails the run so that the field gets removed.

**You are adding `knownFailure`.** Put the failing step last, so the other steps still run.

To see projects with their known failures, or to rerun selected projects without rebuilding:

```sh
pnpm test:ecosystem --list
pnpm test:ecosystem node-ts-esm 'browser-*'
pnpm test:ecosystem --skip-build --skip-pack
```

Projects are chosen by name or glob, and the last command reuses `.pack/anthropic-ai-sdk.tgz`.